Two small bookshops sign up in the same week, and the developer of a reading-recommendation service considers putting both in one container on Amazon Bedrock to save setup time. Each shop is getting Claude with retained conversations kept in customer-controlled storage.

Enterprise Frontier Safeguards (EFS) rules out the shortcut. Every end customer gets a Bedrock project of its own in the platform's AWS account, linked to its own user profile, so that Anthropic can isolate an issue with one customer from the others. The project is created with the AWS CLI:

```bash
aws bedrock create-project \
  --name example-co \
  --data-retention mode=aws_review \
  --region us-east-1
```

The developer runs this once per shop and keeps the project's ID and ARN from each response for later steps. Neither a project nor a user profile may ever be reused for another end customer.